Two surprises on a Claude API bill can share one cause. In one, output-token charges include thinking that the request code never asked for. In the other, requests start running at a higher or lower effort level after the model name changes, although nothing else was edited. Each can happen when the code sets neither reasoning parameter: a model's default may run thinking, and default effort is not the same across models. The fix in a cost review begins with looking up what the chosen model does when `thinking` and `effort` are both left out.